Rippit, a Claude marketplace plugin for bulk AI analysis of large datasets, links every finding back to the rows behind it. That link lets Claude quote the exact ticket, call or document that supports a result. Claude can also read full conversations stored in Rippit and pull out the verbatim quotes, the original word-for-word text, behind a finding.